Everything on the checklist passes. The developer of a recycling-pickup scheduler is an admin, signed in with the `ant` CLI, and sent the request from an address on the organization's IP allowlist. Still, the attempt to give a teammate the admin role through the Admin API returns a 400 with no error code.

A 400 without a code, on a request about an admin, first points to two checks: whether the credential is one that can manage admins, and whether the sending address meets the conditions. An access token from a federation rule, for instance, cannot manage admins. Here both checks are already satisfied, which leaves another explanation: this organization might not support managing admins through the API.

The next step is to try the role change in the Claude Console instead.